Leaving a field out and sending `null` have different effects on the descriptive text of a Claude API workload identity federation rule. Left out, the existing text stays as it is; sent as `null`, the text is wiped and an empty string is stored. New text of at most 2000 characters overwrites the old. The field that works this way is `description` in the beta Update Federation Rule request.